**Q: I remotely signed out another Claude for Government session, but the screen on that machine didn't change. Did it work?**

An unchanged screen is expected. When you sign out another session from the **Sessions** tab in the Claude for Government web portal, the other browser or application is not sent a live message. It finds out the next time it tries to use that session: the attempt is refused, and it asks for a new sign-in. One exception applies at the moment of revocation. A request that was already in flight at that instant may finish, but nothing new can start on the revoked session.